"Which keys do I actually edit?" asks an engineer at a museum digitization service. His self-hosted Claude Managed Agents deployment runs on Kubernetes, and cataloging jobs often have nearly 128 agents describing artifacts at once. One agent starts them by writing a script, which is the beta feature called dynamic workflows.

Both keys live in the server values file, inside the `server.resources` block:

- `requests.cpu` holds the CPU sizing.
- `limits.memory` holds the memory sizing.

CPU goes under `requests` and memory goes under `limits`. Because his runs often approach 128 workflow agents, the per-server maximum when `scheduler.max_concurrent_turns` has its default, he sets them to give each server 4 vCPUs and 8 GiB of memory. If the service uses the Files API, memory rises by 1 GiB to 9 GiB. These keys are the Kubernetes route; on Docker Compose, he would size the host instead.